The Get Plugin endpoint of the Claude Plugins API can be called with curl:

```bash
curl https://api.anthropic.com/v1/organizations/plugins/$PLUGIN_ID \
    -H 'anthropic-version: 2026-10-21' \
    -H "Authorization: Bearer $ANTHROPIC_API_KEY"
```

`$PLUGIN_ID` holds a `plugin_`-prefixed ID. The key is an Admin API key scoped `read:plugins` or `read:org_audit`, or a Compliance Access Key scoped `read:compliance_org_data` while the Compliance API is enabled. The call works for Claude Enterprise organizations without HIPAA readiness enabled.